**I want a role that can send real-time requests to Claude Platform on AWS but can't touch batch jobs. What does the IAM policy look like?**

Allow the inference, token-counting, model and workspace actions along with the two required STS actions, then explicitly deny the three batch actions:

```json
{
  "Version": "2012-10-17",
  "Statement": [
    {
      "Effect": "Allow",
      "Action": [
        "aws-external-anthropic:CreateInference",
        "aws-external-anthropic:CountTokens",
        "aws-external-anthropic:GetModel",
        "aws-external-anthropic:ListModels",
        "aws-external-anthropic:GetWorkspace"
      ],
      "Resource": "arn:aws:aws-external-anthropic:*:*:workspace/*"
    },
    {
      "Effect": "Allow",
      "Action": ["aws-external-anthropic:ListWorkspaces", "sts:TagGetWebIdentityToken"],
      "Resource": "*"
    },
    {
      "Effect": "Allow",
      "Action": "sts:GetWebIdentityToken",
      "Resource": "*",
      "Condition": {
        "ForAnyValue:StringEquals": {
          "sts:IdentityTokenAudience": [
            "https://api.anthropic.com",
            "https://platform.claude.com"
          ]
        },
        "StringEquals": {
          "aws:CalledViaLast": "aws-external-anthropic.amazonaws.com"
        }
      }
    },
    {
      "Effect": "Deny",
      "Action": [
        "aws-external-anthropic:CreateBatchInference",
        "aws-external-anthropic:GetBatchInference",
        "aws-external-anthropic:ListBatchInferences"
      ],
      "Resource": "*"
    }
  ]
}
```

This version assumes SigV4 authentication. For an API key, add `aws-external-anthropic:CallWithBearerToken` to the statement containing `ListWorkspaces`.